Mei maintains the observability stack for a games studio. One dashboard read the text of Claude's replies from request spans, and after a Claude Code upgrade that panel went blank. Months earlier, a colleague had set `OTEL_LOG_ASSISTANT_RESPONSES=0` on the developers' machines.

That variable was the cause. In Claude Code 2.1.354 (December 21, 2026), detailed beta tracing was changed so that `OTEL_LOG_ASSISTANT_RESPONSES=0` also leaves the `response.model_output` attribute off request spans.

To keep the attribute, Mei has two options. She can unset the variable, or she can set it to `1`:

```bash
export OTEL_LOG_ASSISTANT_RESPONSES=1
```

Leaving the value at `0` means that request spans in detailed beta tracing arrive without `response.model_output`, and her panel stays empty.